Someone who wants answers about their money, based on their own balances and transactions, can link bank and card accounts to Claude and phrase questions however they naturally would. Anthropic says the replies come in everyday language, and that when a term is unfamiliar, Claude can explain it. This capability is Personal Finance in Claude, a beta feature announced on November 5, 2026.